**Logbook: one week with a budgeted Managed Agents deployment**

An engineer keeps these notes while running a Claude Managed Agents (beta) deployment, a resource that starts sessions.

**Monday.** Tried to give the deployment a $20 cap by writing `"amount": "20.00"`. Status 400. The amount must be a whole number of US cents written as a string, so decimals are refused. Zero, negative amounts and any `currency` other than `USD` get the same status. This body was accepted in the update, and it is equally valid when creating a deployment:

```json
{
  "budget": {
    "type": "limit",
    "max_list_cost": { "amount": "2000", "currency": "USD" }
  }
}
```

**Wednesday.** Three sessions have run, and together they have cost more than $20. That is expected. The `"2000"` (2,000 cents, or $20) is copied onto every session as its own cap on list cost, meaning consumption priced at public list rates. It bounds each run separately and places no limit on the deployment's total across runs.

**Thursday.** A long session was approaching its cap, so I raised the deployment's amount to `"4000"`. The running session still paused at $20. A deployment budget change reaches only the sessions started afterward; the next session came up with $40.

**Friday.** To resume the paused session I updated the session itself. My first attempt used `"2000"` again and returned 400, because a session's cap cannot be at or below the list cost it has already consumed, and the request that crossed the cap had completed a fraction past it. I read `usage.list_cost` from the session, chose a value above it by more than a cent, and the paused work resumed.